**Q: New to administering Claude Enterprise here. I'm trying to let a colleague run smart reports, but her name is greyed out when I search for her and I can't click it. What am I missing?**

Her access level isn't **Custom roles**. Delegated smart reports access works through custom roles, including the automatic **Smart Reports delegates** role, and those require the member to be on that level. That's why she's greyed out with the label **Not on Custom roles**. Change her access level in **Organization settings > Members**, or in your identity provider if it sets access levels. Then close and reopen **Manage access** and add her.